**Old zod versions with `@modelcontextprotocol/ext-apps` 2.x**

Zod 4.2 or later is needed when an MCP App view on `@modelcontextprotocol/ext-apps` 2.x describes its app tools' input with zod. A schema built with zod 4.1 or an earlier release makes the view answer the `tools/list` request with an error. To confirm this cause before upgrading, set the view's console to the **Verbose** level and find a line beginning with `Sending message` that contains:

```
Schema (vendor: zod) does not implement Standard JSON Schema (~standard.jsonSchema)
```